**Why your exporter does not receive Claude's server-side spans**

The OpenTelemetry (OTel) exporter in your application carries the spans that the Claude SDK creates, but it never sees those created by the Claude API, because they do not enter your process. To receive them, someone with the admin role in your Anthropic organization gives the Console two values, one time: the backend's OTLP (OpenTelemetry Protocol) HTTPS endpoint and its auth header. That registered pair is called a destination. Both span sources were beta on October 13, 2026, and only the Claude API offers the server-side ones.